**Q: I figured that handing a Zoom Team Chat shared space to a new owner means a POST to the admins path. Is that the ownership transfer?**

It is not. In the Zoom Team Chat API, `POST /chat/spaces/{spaceId}/admins` promotes shared space members to administrators. Ownership has a dedicated endpoint, and it uses `PATCH`:

```
PATCH /chat/spaces/{spaceId}/owner
```

The Team Chat reference in the partner-built Zoom plugin for Claude (repository anthropics/knowledge-work-plugins) summarizes this operation as "Transfer shared space ownership" and gives its operation ID as `transferSpaceOwner`. It is the only operation listed on the `/owner` path among the 13 in the Shared Spaces tag.